**Q: Which Helm value makes the MCP tunnel's outbound rule for Anthropic go to our forward proxy?**

That's `networkPolicy.egress.anthropic` in the install's `values.yaml`. Give it the IP ranges and the port of your network's HTTP forward proxy, and the Claude Enterprise MCP tunnel chart's Anthropic egress rule then targets that proxy. Don't confuse it with `mcp-proxy`, the tunnel stack's own proxy, which is a separate component.

On a running stack where the forward proxy was added under `networkPolicy.egress.mcpServers`, this edit is the first step of the change that removes the pods' direct route to Anthropic. Make it only once the tunnel client's `doctor` command shows each pod connecting through the forward proxy.